Whether a Cowork plugin needs an MCP server running as a local process or one reached remotely, the configuration goes in one place. A local process uses the stdio type. Remote servers come in two kinds, distinguished by transport: server-sent events (SSE) and streamable HTTP (HTTP). All three are declared as named entries under the `mcpServers` key of a JSON file at the plugin root, which the create-cowork-plugin skill in Anthropic's knowledge-work-plugins repository names `.mcp.json`.